# Code Review: `includeContext` in an MCP Sampling Request

The change under review sets this parameter on a Model Context Protocol (MCP) `sampling/createMessage` request:

```
includeContext: "thisServer"
```

**Reviewer:** Please change this value. SEP-2596, the MCP feature lifecycle policy created on 2026-04-17, classified `"thisServer"` and `"allServers"` as Deprecated. The migration path it gives is to leave the field out, or to write:

```
includeContext: "none"
```

**Author:** I remembered these values being called "soft-deprecated", and I assumed that was a milder status.

**Reviewer:** It was unclear before the policy, and the policy closed the gap. These two values and the HTTP+SSE transport were already described as deprecated, so both features were moved into the Deprecated state without having to meet the deprecation-SEP requirements after the fact. "Deprecated" and "soft-deprecated" now carry one meaning. That exception applied only to features already described that way on the date the SEP reached Final, and anything deprecated later goes through the whole procedure.

**Author:** The `@deprecated` annotation is on the entire `includeContext` property. Doesn't that make `"none"` deprecated too?

**Reviewer:** The grandfathered deprecation names only `"thisServer"` and `"allServers"`. The tag sits on the property because `includeContext` is a string-literal union, and a per-value `@deprecated` tag cannot be expressed on one. HTTP+SSE shows the other edge case: it has no `schema.ts` types at all, so its notice appears only in the transport prose.

**Author:** How long do the two values last?

**Reviewer:** They have no independent removal clock. SEP-2577 deprecates the Sampling feature as a whole, and these values follow Sampling's schedule, being removed no later than Sampling itself. Keep in mind that switching to `"none"` still leaves this request on Sampling.